# Briefing: error codes in the beta Claude Tag API

The beta Claude Tag reference on platform.claude.com (`/docs/en/api/beta/organization/claude_tag`) covers the object types for Claude Tag settings on Slack channels and workspaces. Alongside them it defines error-detail objects. Each of these carries an `error_code` string, and each code has its own object. `BetaClaudeTagWritesNotEnabledErrorDetails`, for example, has this shape:

```json
{ "error_code": "claude_tag_writes_not_enabled" }
```

The codes below are grouped by the subject in their names. The reference defines other codes as well.

**API keys, enablement and compliance configuration**

- `api_key_scope_missing`
- `organization_level_scoped_api_key_required`
- `claude_tag_credentials_not_enabled`
- `claude_tag_writes_not_enabled`
- `compliance_configuration_restricted`

**Bundles and plugins**

- `bundle_attachment_not_supported`
- `bundle_limit_exceeded`
- `bundle_on_call`
- `plugin_limit_exceeded`

**Domains**

- `domain_already_exists`
- `domain_limit_exceeded`
- `domain_read_only`

Of the twelve objects behind these codes, eleven have `error_code` as their only field. The exception is `BetaDomainAlreadyExistsErrorDetails`, which adds a string field named `domain_id`. That field holds the identifier of the Bundle Domain concerned, and the identifier starts with `apr_`.

Three of the listed codes share the ending `_limit_exceeded`: one for bundles, one for plugins and one for domains. Their objects are `BetaBundleLimitExceededErrorDetails`, `BetaPluginLimitExceededErrorDetails` and `BetaDomainLimitExceededErrorDetails`.